A finance analyst asks an engineer for one table that shows every spending ceiling on the company's Claude usage, with a way to narrow it to a single workspace. At present she collects the numbers by asking each team.

The list spend limits endpoint fits, and the Anthropic C# SDK built it up over three releases. Version 12.53.0 (2026-09-30) added the endpoint. Version 12.57.0 (2026-10-14) began returning a Console organization's usage-tier spend cap as a spend limit, and that entry is read-only. Version 13.0.0 (2026-10-21) added a `workspace_id` filter and the `usage_tier` scope type to list spend limits. The per-workspace view therefore needs 13.0.0, a major release whose support for API version 2026-10-21 was marked as a breaking change.